**`~~notebook` in the Data Analyst plugin**

`~~notebook` is the placeholder for the notebook connector category in the Data Analyst plugin, part of the anthropics/knowledge-work-plugins repository on GitHub. In the plugin's files it stands for whatever notebook tool the user connects. The plugin includes one MCP server for this category, Hex. Its `CONNECTORS.md` lists three further products as other options rather than included servers: Jupyter, Deepnote and Observable.